`print(anthropic.__version__)` displays the version of the Anthropic Python SDK, the `anthropic` package that Python applications use to call the Claude API. The expression `anthropic.__version__` holds the version that is running, so the printed value describes the copy of the package in use by the current program.

```python
import anthropic

print(anthropic.__version__)
```

The output is useful after an upgrade, since a Python environment can still be using an older version than the one you expected.